# Questions and answers: moving Claude Desktop on 3P from Agent Platform to the Anthropic-managed service

Google Cloud's Agent Platform (formerly Vertex AI) is managed by Google. Claude Models on Google Cloud (Anthropic managed) is the Claude API, operated by Anthropic and billed through Google Cloud. Claude Desktop on 3P treats them as separate providers.

**Why do keys for the Anthropic-managed provider start with `inferenceVertex`?**
Three key names are shared with Agent Platform: `inferenceVertexOAuthClientId`, `inferenceVertexOAuthClientSecret` and `inferenceVertexCredentialsFile`.

**Can the Agent Platform configuration be reused?**
Write a new one when you move, and use Claude API model IDs in it.

**Which model IDs go in, and when are they required?**
IDs are identical to those on the Claude API, for example `claude-sonnet-5-5`. The `inferenceModels` key, shown as **Models** in the app, needs at least one full model ID for in-app Google sign-in, gcloud sign-in and a credentials file. A helper script needs no list.

**What does `inferenceCredentialKind` take?**

| Method | Value |
| - | - |
| In-app Google sign-in | `interactive` |
| gcloud sign-in | `vendor-profile` |
| Credentials file | `vendor-profile` |
| Helper script | `helper-script` |

**Does `inferenceVertexRegion` pin requests to a region?**
It doesn't for this provider. Requests go to the `global` location at `claude.googleapis.com` whether or not `inferenceVertexRegion` is set. An organization that needs to select an inference region uses Agent Platform.

**Does `inferenceVertexBaseUrl` change the endpoint?**
Setting it makes no difference to the destination either. Claude Desktop still sends this provider's requests to `claude.googleapis.com`.